Someone at an appliance-repair chain pasted last year's access key into the setup for a parts-ordering agent. The session started without complaint, and the mistake surfaced only when the agent first called the supplier's service.

On Claude Managed Agents, `sessions.create()` catches one kind of access problem: it returns a 400 when `limited` networking blocks one of the agent's MCP server hosts. A wrong credential does not show up there, and neither does a blocked host that the agent reaches only from the sandbox at run time. Both fail on first use.

A job that depends on MCP servers, credentials or locked-down hosts should therefore open with one cheap probe turn:

```
Confirm you can reach the parts supplier and list 1-2 items; don't start the task
```

The code verifies the reply and then sends the real kickoff. Jobs without external dependencies skip the probe.